Acting on its own is something an ABC Legal agent has to earn by matching or beating humans on its specific task. Until then, most agents only recommend: a person accepts or rejects the call in a banner on the job, or replies in a Slack thread. Those good and bad calls become labeled data for evals, for benchmarks across frontier models, and for the Harvester and Tuner agents that turn feedback into proposed changes. The same measurement framework keeps watching for performance changes after promotion. Anthropic's August 2026 Claude Managed Agents story calls the promoted state automation mode.